A video-tooling engineer found two overlapping proposals, one for adding and removing server content and one for streaming binary data. He worries that they will sit open forever and leave him guessing which to follow.

The Model Context Protocol (MCP) Filesystems Working Group counts resolving each proposal in this space as a success criterion. The two he found are SEP-2571, Resource Submission for Agent Coordination, which proposes `resources/create` and `resources/delete`, and SEP-2532, Resource Streaming for Binary Content Delivery, which proposes `resources/stream`. Both were open when the charter, last changed 2026-10-27, was written.

Each should end in one of three ways: folded into the group's design, superseded, or explicitly scoped out. Resolution therefore does not guarantee adoption, and the proposed methods may not survive in their present form.